Kofi's chat client always routes server-initiated prompts to one fixed model, discarding whatever the server suggests. A server author complains that her requests for a particular model family are being thrown away, and Kofi asks whether he must obey them.

In Model Context Protocol (MCP) Sampling, where servers ask the client's LLM for completions, servers send model preferences with `hints`:

```json
{
  "hints": [
    { "name": "claude-3-sonnet" },
    { "name": "claude" }
  ],
  "speedPriority": 0.8
}
```

The 2026-07-28 specification says clients SHOULD respect these hints. They remain advisory, so the final model choice belongs to Kofi's client. Hints match model names as substrings, are evaluated in order of preference, and MAY be mapped to an equivalent model from another provider.

Version `2026-07-28` also deprecates Sampling: new implementations SHOULD NOT adopt it, and existing ones SHOULD integrate directly with LLM provider APIs instead.